A copywriter left a marketing agency on the tenth of the month, and the operations lead removed her account from the company's Claude organization. He then watched the card statement for money coming back, and none arrived.

Removing a member from a Claude Team plan does not produce an immediate credit or refund. What the agency gets is an open seat, the paid place on the plan, which becomes available to assign to another member. The rule is the same when a member is removed in the middle of a billing cycle on a monthly plan and when a member is removed during the subscription year on an annual plan. The practical step for the operations lead is to assign the freed seat to the copywriter's replacement or to another colleague who needs access to Claude.